A backend engineer wants to group his agent's activity by the user request that caused it, and to note which permission setting was active. His first attempt crashes now and then with a `KeyError`.

The cause is that some shared fields are optional. In the Python Agent SDK (`claude-agent-sdk`), hooks are callbacks that run on agent events, and each hook input includes the fields of `BaseHookInput`. Three of those fields are marked `NotRequired` and may be absent: `permission_mode` (a `str` with the current permission mode), `prompt_id` (a `str` with the UUID of the user prompt being processed) and `effort` (of type `HookEffort`). He should read them with `.get()`:

```python
def optional_context(hook_input):
    return (
        hook_input.get("prompt_id"),
        hook_input.get("permission_mode"),
        hook_input.get("effort"),
    )
```

He can group entries by `prompt_id` when it is present and keep a separate group for entries without one.